**Sessions and their fixed model**

A session in Claude Managed Agents (beta) keeps the model it started with and can't change it later. That matters at retirement time. After the model of the session's agent is retired, each new turn fails, and the client receives a `session.error` event whose type is `model_request_failed_error`. To continue working, update the agent to a supported model and create a new session from it, for example with `client.beta.sessions.create()` in Python or `POST /v1/sessions`.